**Architecture decision record: invoice pipeline on Claude Managed Agents**

*Status:* accepted. *Platform:* Managed Agents (beta), Python SDK.

*Context.* One agent carrying every tool extracts, checks and tabulates invoices.

*Decision.* Split it into specialists, each with a narrow prompt and tool set, a recognized good use of a multiagent session. A lead (the coordinator) delegates to them.

```python
verifier = client.beta.agents.create(
    name="Invoice verifier",
    description="Read-only. Give it a JSON path and its invoice path; it reports mismatched fields.",
    model="claude-sonnet-5-6",
    system="Compare the JSON with the invoice and list every mismatch.",
    tools=[{"type": "agent_toolset_20260401",
            "default_config": {"enabled": False, "permission_policy": {"type": "auto"}},
            "configs": [{"name": n, "enabled": True} for n in ("read", "glob", "grep")]}],
)
multiagent = {
    "type": "multiagent_20261001",
    "subagents": {"type": "enabled", "predefined_agents": [extractor.id, verifier.id],
                  "inline_agents": {"type": "disabled"}},
    "workflows": {"type": "enabled", "predefined_agents": [verifier.id],
                  "inline_agents": {"type": "disabled"}},
}
```

Here `extractor` is a second agent created the same way, and `multiagent` is passed as the top-level field of that name on the lead's `agents.create()` call.

*Names and descriptions.* The lead reads them to decide whom to spawn, so each says what the agent does well and what input it needs. Names are unique across the roster.

*Workflows.* Dynamic workflows are on by default with `multiagent_20261001` and are recommended for every team. The lead's `system` prompt names the trigger: "For a batch of hundreds of invoices, start a workflow run that repeats the verification on each." Sessions get a budget because workflows are on.

*Rejected alternative.* Letting the extractor manage its own helpers. Delegation has one level only, so a roster member must not define `multiagent`. Any helper joins the lead's roster directly.